# Case study: a model switch that moved every click

Consider a service that sends 1920×1080 screenshots to the Claude Messages API and clicks wherever Claude points. It was built on a high-resolution-tier model, where that size fits, so the server never resized anything and coordinates matched the screen.

**What changed.** The team moved to a standard-tier model. Requests kept succeeding, but each screenshot was now downsized on the server to 1456×819, and the returned points referred to that smaller image. Nothing reported the shift.

**Why the pipeline didn't catch it.** Sending correctly sized images protects coordinates only for as long as the sizes remain correct. A move to another resolution tier, or a new supplier of images, can bring server-side resizing back unnoticed.

**The guard.** The optional `transformations` field on an image content block converts the resize into a failure:

```json
{
  "type": "image",
  "source": { "type": "base64", "media_type": "image/png", "data": "..." },
  "transformations": { "oversized_image": "error" }
}
```

With this marker, the first request after the switch fails with a 400 `invalid_request_error`:

```text
messages.0.content.0: image dimensions 1920x1080 exceed the maximum image size of a model named on this request and would be downsized to 1456x819; scale the image to at most 1456x819 or set the image's oversized_image setting to "downsize"
```

**The repair.** The service scales the screenshot to 1456×819 and sends the request again. The reported figure is the largest size at that aspect ratio accepted by all models the request names, since the check runs against every named model's limits. The guarantee also holds under the server-side fallback beta: whichever mode is in use, a marked image is never served in resized form.